# Worked Example: Pressure-Testing a $2M Capital Campaign in the Claude App

A development director has asked Claude, in the Claude app, for a gift pyramid for a $2M goal: the campaign laid out in tiers from the lead gift down. Claude builds it on standard campaign math, which takes about a third of the goal from the top one or two gifts, tapers through five or six tiers, and assumes three or four prospects per gift at each level. Three follow-ups test the result.

**First, one tier up close.** Clicking a tier has Claude measure its prospect requirement against the typical pipeline of a similarly sized organization, name the gap, and give the two or three usual ways of closing it. The director can also ask in words:

```text
Focus on the $100K to $250K tier. How many qualified prospects do I
realistically need, how many does a typical org my size have at that level,
and what do campaigns usually do when the gap is that big?
```

**Second, a constraint.** The director believes the largest gift will not exceed $250K and asks Claude to redraw on that assumption and show where the pressure moves. Since the top tiers bear most of the goal, the cap reshapes all the tiers beneath.

**Third, time.** A pyramid is a snapshot, and feasibility depends on time. Claude can stretch each tier across the months that cultivation and closing typically take:

```text
For each tier, give me a rough cultivation timeline, meaning how long from
first real conversation to close, and lay it out so I can see whether an
18-month campaign is realistic given where our pipeline actually is today.
```